**Runbook: pointing a C# Claude application at the right endpoint**

Applies to: .NET applications that use `AnthropicClient` from the Anthropic C# SDK.

**Baseline.** With no base URL configured, the client sends requests to `"https://api.anthropic.com"`, the default for `BaseUrl`. No such fallback value exists for `ApiKey` or `AuthToken`.

**Procedure A: change the endpoint for a deployment without editing code.** A client written as `AnthropicClient client = new();` reads these variables:

| Variable | Property it sets |
| --- | --- |
| `ANTHROPIC_BASE_URL` | `BaseUrl` |
| `ANTHROPIC_API_KEY` | `ApiKey` |
| `ANTHROPIC_AUTH_TOKEN` | `AuthToken` |

Set `ANTHROPIC_BASE_URL` in the deployment's environment and start the application.

**Procedure B: fix one setting in code and leave another to the environment.** Manual options go in an object initializer, and the two approaches can be mixed:

```csharp
using Anthropic;

// Key set in code; ANTHROPIC_BASE_URL can still come from the environment
AnthropicClient client = new() { ApiKey = "my-anthropic-api-key" };
```

**Procedure C: redirect a single call.** Place `WithOptions` in front of the call. In this snippet `parameters` is a `MessageCreateParams` object:

```csharp
using System;

var message = await client
    .WithOptions(options =>
        options with
        {
            BaseUrl = "https://example.com",
            Timeout = TimeSpan.FromSeconds(42),
        }
    )
    .Messages.Create(parameters);
```

**Rollback.** Procedure C needs none. `WithOptions` leaves the original client or service as it was, so the next call made directly on `client` uses the earlier URL and timeout. To undo procedure A, remove the variable, and a newly created client falls back to the default URL.